Before any TRES Finance organization setting is altered, the user is meant to see what will change and approve it. The prescribed order is read, show, warn, ask, execute, confirm. In practice, that means fetching the existing values, presenting old and new values in a before/after table, flagging high-risk settings when they are part of the change, requesting approval, running the mutation, and displaying the returned values. These six steps are the instructions that the tres-settings-management skill, from the TRES Finance plugin for Claude Code, gives to Claude.